Kwame staffs a help desk and keeps receiving screenshots of Claude Code failing to connect, each worded differently. He wants to sort them without guessing.

When the TCP connection to the API fails or never completes, Claude Code names the kind of failure for common error codes and keeps the code in parentheses. Two of the messages carry no code:

```text
Unable to connect to API. Check your internet connection
Connection refused — a firewall or proxy may be blocking it (ConnectionRefused)
Can't reach the API server — check your internet or DNS (ENOTFOUND)
No internet route — check your connection or VPN (EHOSTUNREACH)
Couldn't connect through your proxy (ERR_PROXY_TUNNEL) — the proxy refused the tunnel: check its credentials and that it allows this host
Connection dropped (ECONNRESET)
Request timed out. Check your internet connection and proxy settings
```

The wording tells Kwame where to look. `ENOTFOUND` points to internet access or DNS, `EHOSTUNREACH` to the connection or VPN, and `ERR_PROXY_TUNNEL` to the proxy's credentials and allowed hosts. Versions before v2.1.227 worded the coded messages as `Unable to connect to API` plus the code.